A request that registers an OIDC issuer for workload identity federation in the Claude API may fail with HTTP 403. For the beta Create Federation Issuer call (`POST /v1/organizations/federation_issuers`), the named error code paired with that status is `sandbox_egress_restricted`. Error handling around the call should not stop at this one code, since the general HTTP errors available to any method apply to issuer creation as well.